**Planning sheet: an async driver for the browser toolset with `AsyncAnthropic`**

With `AsyncAnthropic` in the Anthropic Python SDK, a driver for the beta `browser_toolset_20260801` subclasses `BetaAsyncAbstractBrowserToolset20260801`. Its member tools, `_browser_state` (the driver's report of the browser) and `close` are all `async def`.

**Imports.** Driver classes and result types come from `anthropic.tools.browser`. Errors come from `anthropic.tools`. Generated inputs, blocks and `*Param` types come from `anthropic.types.beta`.

```py
from anthropic.tools.browser import BetaAsyncAbstractBrowserToolset20260801, BetaToolsetCallContext
from anthropic.types.beta import BetaBrowserLeftClickInput

class MyAsyncBrowser(BetaAsyncAbstractBrowserToolset20260801):
    def __init__(self, backend, **options):
        super().__init__(**options)
        self.backend = backend  # your own async browser client

    async def left_click(self, context: BetaToolsetCallContext, input: BetaBrowserLeftClickInput) -> None:
        await self.backend.click(input.target, input.tab_id)
```

This excerpt omits `_browser_state`, which every driver must implement.

**Members to decide on.** Override those the backend supports, and the rest are sent as `enabled: false`.

- Navigation and tabs: `navigate`, `list_tabs`, `new_tab`, `switch_tab`, `close_tab`
- Reading: `read_page`, `get_page_text`, `read_console`, `read_network`, `find`
- Viewing: `screenshot`, `zoom`, `scroll`, `scroll_to`
- Clicks: `left_click`, `right_click`, `middle_click`, `double_click`, `triple_click`
- Pointer: `hover`, `left_click_drag`, `left_mouse_down`, `left_mouse_up`, `mouse_move`
- Keyboard and forms: `type`, `key`, `hold_key`, `form_input`, `file_upload`
- Other: `wait`, `javascript_exec`

Four of them (`file_upload`, `read_console`, `read_network` and `javascript_exec`) stay off while the `configs` option is unset.

**Tab bookkeeping.** Pass `input.tab_id` through in every member that takes it, as `left_click` does above, and report exactly one tab as `active`, truthfully. The approval callback `confirm` sees the URL from the last report and does not query the browser. Once `new_tab` has run, the call fails unless the new tab is the sole active one.